**Progress and failures in the clinical-trial-protocol skill**

The clinical-trial-protocol skill, part of Anthropic's anthropics/healthcare repository, gives Claude rules for tracking its six-step full workflow. A step already marked complete in the metadata is to be skipped with the message "✓ Step [X] already complete". Claude is also to display "Progress: [X/6] steps complete" together with an estimated remaining time. If a step fails, the instruction is to ask the user to retry or exit, and to save the current state so the workflow can resume.